**Worked example: a Claude Cowork task from phone to review**

Suppose an analyst on the Max plan wants a short comparison of last week's marketing numbers with the week before. Claude Cowork, which completes multi-step tasks in files and tools the user picks, runs on mobile as well as web and desktop, so the request can begin on a phone.

1. **State the goal.** The analyst says what the result should be, and Claude determines how to get there.

2. **Let it run.** Claude keeps working in the cloud even though the analyst's laptop is closed. Max has this automatically, like Pro, Ultra and Team, whereas an Enterprise plan opts in.

3. **Check in.** From anywhere, the analyst can look at progress, redirect Claude or review the finished work.

Some tasks need a different starting point. If the numbers sit in a folder or an application on the analyst's own computer, the desktop app is the place to begin, because web and mobile cannot reach those.

To get at information, Claude follows an order of preference. Plugins and integrations come first, the browser is the fallback when needed, and the screen is the last resort. Anthropic's reason is that a direct integration is faster and more precise than navigating through the screen.

That last option is called computer use: Claude interacts with the screen to open apps, navigate the browser or run tools. It is in research preview for Cowork and for Claude Code. Claude is designed to ask permission before accessing each application, and the analyst can see its actions and stop it at any step.